Input validation in a robotics company's admin command-line tool rejects any project ID that doesn't begin with `claude_proj_`. Lately it refuses real projects whose IDs begin with `chan_`.

Those belong to the new projects experience, in which a project is one ongoing conversation coordinated by Claude. Classic projects, which bundle chats, use `claude_proj_`. The prefix check should go: the Claude Compliance API asks callers to treat project IDs as opaque strings, and each of its chat, file and project endpoints that reads a project by ID accepts either form.

To distinguish the kinds, use the `is_coordinated` field on the project, as in this Python line:

```python
kind = "new experience" if project["is_coordinated"] else "classic"
```

It is `true` for the new projects experience and `false` for a classic project. Access requires a Claude Enterprise organization and a Compliance Access Key with `read:compliance_user_data`.